`GET /v1/organizations/rbac_groups` is the Admin API endpoint that lists a Claude Enterprise's groups. Its results include `scim` groups, the ones managed by an identity provider. Calling it takes a key with the `read:rbac_groups` scope. The Python SDK places the method under the beta namespace:

```python
client = anthropic.Anthropic()

groups = client.beta.organization.rbac_groups.list(limit=20)

for group in groups:
    print(f"{group.id}: {group.name} ({group.source_type})")
```